**We keep our hiring budget in Claude Sheets. I assumed a deck or dashboard could point at that sheet and read its figures. How do I link them?**

That link doesn't exist. Docs, decks, and dashboards can't use a sheet from Claude Sheets as a data source, which is one of the current limitations of this beta spreadsheet built into Claude. Your budget therefore can't feed a deck or a dashboard directly. For a visual view of the figures, add charts inside the sheet itself: bar, line, and pie charts are available, along with other types Claude can generate. To take the figures elsewhere, export the sheet as an .xlsx or CSV file, or use "Send to" to continue in another tool.